**I picked `"between_tools"` expecting deeper analysis of each tool result, and I only see short status notes. Misconfigured?**

The setting is behaving as intended, though the name led you astray. On the Claude API, the `"between_tools"` thinking type does no reasoning ahead of the first tool call and none after a tool result. What it returns after a result is progress updates with text, which are the notes you're seeing. The `"disabled"` type does no reasoning at either point either, and it returns no thinking at all. For real analysis of tool output, use adaptive thinking, which reasons after a tool result when the result calls for it, on every model that has it. Make the switch between turns, since one tool loop runs with one thinking setting.